Rerunning the translation step of the Claude Code Migration Kit picks up where the last attempt stopped, because the remaining work is derived from what exists on disk. An entry in `migration/manifest.tsv` stays queued while its translated file is absent and drops out once that file exists. Claude processes the queued entries through a workflow, batch by batch, at a size set by the `[100]` placeholder in `prompts/04-translation-kickoff.md`.